A regional sales director, Helen, reviews decks from six reps, and each one arrives in a different layout with its own idea of what belongs on the coverage slide. One rep has a Claude skill, a saved set of instructions for one task, that produces exactly the format she wants.

On Claude Team and Enterprise plans, that rep can share the skill with the team, as long as skill sharing hasn't been turned off for the organization. A skill packages the process, so each colleague runs it on their own territory and the decks come out in the same format. Sharing alone doesn't activate it for anyone: every person has to turn the skill on before using it the first time. Helen's rollout note to the team should include that step.